**Q: So I keep reading about everything the demo calculator in Anthropic's "Tool evaluation" cookbook can't do. I'm guessing really tiny numbers like Planck's constant break it too?**

They don't. The example calculator tool in that Claude Cookbook recipe (September 2025) handles scientific notation correctly. In the sample report (the recipe's Python agent loop sets the model to `claude-sonnet-4-6`), an agent computed the energy of a 550-nanometer photon with E = hc/λ by passing this as the `expression` parameter:

```python
6.626e-34 * 3e8 / (550e-9)
```

The tool returned 3.614181818181818e-19. The agent formatted that as `3.61e-19`, which matched the ground truth, after a single calculator call. Its feedback said the tool handled scientific notation correctly, though it still asked for a description of acceptable syntax.